My Agent Skills run in Java finished and supposedly made a spreadsheet. The download method wants a `fileId`, but the response has no obvious field for it. Where is it hiding?

It sits a few levels down in the code execution result. For a non-beta Claude response in the Anthropic Java SDK, start from each content block and follow these accessors in order:

1. `block.bashCodeExecutionToolResult()` gives the result, `r`.
2. `r.content().bashCodeExecutionResultBlock()` gives the result block.
3. `.content()` gives the entries, and each one has `.fileId()`.

Don't stop at the bash variant: check `block.codeExecutionToolResult()` as well. With an id in hand, fetch the skill's output:

```java
client.files().download(fileId)
```

Agent Skills and generated files are both non-beta, so the request itself uses `client.messages()`.